**The `required` field on MCP prompt arguments**

`required` marks an argument of a Model Context Protocol (MCP) prompt, a reusable server-provided template, as mandatory when its value is `true`. In every other case the argument is optional. That covers an explicit `false` as well as leaving the field out altogether. Both of these arguments from a vacation planning prompt are optional:

```json
[
  {
    "name": "travelers",
    "description": "Number of travelers",
    "required": false
  },
  {
    "name": "interests",
    "description": "Comma-separated list of interests"
  }
]
```